A freelance developer ran a security scan while halfway through a refactor, and the report's opening paragraph mentions uncommitted work without listing any files. She wonders whether something was left out. The Claude Security plugin for Claude Code behaves this way by design. Its report spec tells the Security Lead, the agent that writes `CLAUDE-SECURITY-RESULTS.md`, to read `revision.dirty` in the run directory's `scan-meta.json`. When the value is `true`, the report says the repository's working tree held uncommitted changes or untracked files. Which ones is not recorded, so the report must never name or explain them. When the value is `null`, the report says the tree state could not be determined. In any other case it says nothing about the tree state.